Grace coordinates programs at a nonprofit and tries to mark a Claude project with the name of a newly launched program. The organization restricts that label to approved names, and the update fails with HTTP status 400.

The Claude API's beta project tag error is `tag_value_not_on_list`. The tag key, the API's term for the label, accepts only its active listed values or the value the project already has. The new name is neither, so it must be added to the list first:

```
POST /v1/organizations/apps/project_tag_keys/{project_tag_key_id}/values
```

One case needs a different route. If the name is on the list but archived, this call leaves it archived, and it must be made active again in claude.ai's settings. Checking `archived_at` in the response tells Grace which case she has. The error's `details` object is `BetaTagValueNotOnListErrorDetails`.